**Updating Real-Time Media Streams app status in Zoom**

For updating a participant's Real-Time Media Streams (RTMS) app status, the Zoom Meetings API offers `PATCH /live_meetings/{meetingId}/rtms_app/status`, with `{meetingId}` replaced by the meeting's identifier. Scope names are set per operation, and the Zoom plugin's Meetings reference in anthropics/knowledge-work-plugins advises checking the API Hub operation page for the exact scopes before implementation. That reference gives the call's operation ID as `meetingRTMSStatusUpdate`.